# Risk register for a Claude Enterprise MCP tunnel on Docker Compose

Four risks in an MCP tunnel deployment each map to a configuration choice. The proxy is `mcp-proxy`, a route is a named server address behind it, and a CA is a certificate authority that the tunnel trusts.

| Risk | Control |
| --- | --- |
| Server-side request forgery | Narrow `upstream.allowed_ips` |
| Routes to unauthenticated servers | Route only to MCP servers that require OAuth |
| Exposure of a CA key ("Your own CA") | Create a CA for this tunnel only |
| Proxy impersonation ("Your own server certificate") | Dedicate the CA to the tunnel |

**Request forgery.** In `config/mcp-proxy.yaml`, list the smallest ranges that cover the routed servers. For one server at `10.0.12.7`:

```yaml
upstream:
  allowed_ips:
    - 10.0.12.7/32
```

**OAuth.** Besides OAuth-protected MCP servers, the one other valid target is their authorization server, if sign-in needs it. It gets a route for OAuth sign-in through the tunnel when it is inside your network or when its source-IP allowlist blocks Anthropic.

**Key exposure.** Under "Your own CA", the CA key is readable by anyone who can read `data/` on Docker Compose, or the namespace's Secrets on Kubernetes. The company CA therefore never enters the deployment. Generate a separate one in a new, empty directory with OpenSSL, using a `secp384r1` key, `-sha384`, `-days 1825`, `basicConstraints=critical,CA:TRUE,pathlen:0`, and `keyUsage=critical,keyCertSign,cRLSign`, and add it to the tunnel with an Owner.

**Impersonation.** Under "Your own server certificate", a connect token holder who can get your CA to issue a certificate for your tunnel domain can pose as your proxy. This option also runs no setup component or renewal job, which leaves timely renewal of the server certificate to you.